The handover checklist at a piano-tuning service has one blank line: what counts as "done" for the trial that lets Claude reach a tool server with no public port? The developer nearly writes "containers are up."

That trial is the MCP tunnels quickstart for Claude Platform (MCP tunnels are in research preview), and its finish line comes later. An MCP tunnel connects Claude to a private MCP server, here a sample with one tool named `hello`. Create a session on the Claude Console's Sessions page with an agent attached to the tunnel (**Subdomain** `echo`, **Path** `mcp`), then send:

> Use the hello tool to greet tunnel.

The session should display a tool call, followed by the result of that call. With both visible, the tunnel is verified end to end. The checklist line can read "tool call and result shown in a Console session."